Sofia, a technical writer, keeps a refunds playbook inside the folder of a broader billing playbook on her team's MCP server. Each has its own main instruction file. An agent often arrives at the refunds playbook from the billing one, and she is unsure which folder its links should start from.

The MCP Skills Extension (SEP-2640, created 2026-04-23) addresses nested Agent Skills directly. Each `SKILL.md` has its references resolved against its own directory, so a relative reference in a nested skill's `SKILL.md` resolves against the nested skill's root, regardless of how the file was reached.

Suppose the outer skill is `skill://acme/billing/SKILL.md` and the inner one is `skill://acme/billing/refunds/SKILL.md`. When Sofia writes `references/GUIDE.md` in the inner file, a client resolves it to `skill://acme/billing/refunds/references/GUIDE.md`, even if the agent came through the billing skill. She does not add a `refunds/` prefix to links in the inner file.